Before comparing accounts with an estate plan, an advisor's brief covers three kinds of background. The first is a recap of earlier discussion and actions taken. The second is a list of key estate documents showing whether each is signed or executed, with document-internal observations. The third is the prior year's tax figures, each traced to its return or report, with every rate paired with its tax dollars and income basis. Anthropic's estate-and-tax-brief skill (Claude for Financial Advisors plugin) titles these Since We Last Met, Document status and Prior-year tax look-back.